**Why `system` and `tools` come back when you shorten the history**

On continue requests, a Claude message thread (beta) supplies the system prompt and tool definitions itself. Shortening the history is different: stored turns can only be added to, never replaced, so the short version has to begin a separate thread, and that first request includes `system` and `tools` again. Your code produces the recap and sends it as a normal message. This is compaction with your own summary, available wherever threads are supported, on any supported model, with no extra beta header.